**Q: I'm new to Claude Code. What are environment variables actually used for, and are they the only way to configure it?**

Claude Code reads environment variables to control behavior such as which model it selects, how it authenticates, where it routes requests, and whether certain features are toggled on or off. `ANTHROPIC_MODEL`, for instance, is a variable for model selection.

They are one option among several. Many of the same behaviors can also be configured through a field in a settings file, through a CLI flag passed when you launch `claude`, or through a command typed inside a session, such as `/model`. When a behavior is set in more than one of these ways, which value applies depends on the specific feature.